Claude helped one nonprofit find savings that, in its words, it would "never have spotted on our own." Quoted on the Claude for Nonprofits page, the organization said it used Claude to show a partner agency what the agency was paying at retail compared with buying through the nonprofit. It reported that the agency now spends 40% less to feed the same neighbors.